Between back-to-back appointments, Rafael has a minute to grasp where a household's estate funding stands, and he doesn't want a long chat recital of every account. The estate-and-tax-brief skill in Anthropic's Claude for Financial Advisors plugin tells Claude to lead its chat response with the brief's Executive Summary, two or three plain-English sentences, using the same sentences that open the file.

The comparison table, which sets each account's intended ownership against its actual titling, stays in the file along with the prioritized flags, since the advisor can read them there. The chat moves on to directions the run can actually deliver. For any flagged mismatch, the skill has Claude recommend that the advisor involve the household's estate attorney before advising the client on next steps, and that sentence appears on each flag, whatever its priority tier.